"Building commerce agents with Claude" is the Anthropic article that launched its commerce blueprint, a repository with reference implementations of a shopping agent and a merchant agent. Under the heading "Trusted across the industry," it collects testimonials from companies that serve shoppers, travelers, subscribers and merchants and that build and run agents on Claude. Those quoted include Priceline, which discusses its AI assistant Penny, as well as Intuit, Klaviyo, Wix, Zomato and Square. Partner statements referencing Visa and Accenture appear in the same group.